A QA tester named Vusumuzi Campbell opens the browser console during a failed Zoom Cobrowse join and sees several warnings from an ad blocker. He is about to file the bug as "caused by extension."

The Cobrowse preflight runbook in the partner-built Zoom plugin (anthropics/knowledge-work-plugins) advises against that conclusion at this stage. Its wording is: "Do not treat extension/adblock warnings as root cause until API/session checks fail."

So Vusumuzi should run the API and session checks before he assigns blame. The same runbook supplies them: confirm the customer and agent roles, the PIN source, the JWT claim names and the session order, and check that the backend config endpoint and the customer and agent pages respond as expected. The console warnings alone are not grounds for naming a root cause.